**Before I ask our infra team to hook up an in-house Git service, what does it have to support to work with self-hosted Claude Managed Agents?**

Start with authentication. The Git host must accept HTTP Basic authentication in which the username is `x-access-token` and the password is the token. Then check three protocol limits with your team. The server has no support for SSH. It has no support for Git LFS either. It also refuses redirects, and that includes the redirect for a renamed repository, so give sessions the repository's current URL. The host additionally needs an entry in `git.allowed_hostnames`, the list of Git hosts that a session's repositories can be on.